`Enable Claude Tag in Slack` (on the Slack page), `Enable Claude Tag in this workspace` and `Enable Claude Tag in this channel` are the enable switches of Claude Tag's scopes. Together with each scope's `Claude Tag version` under `Advanced`, they determine where Claude Tag answers in Slack. The version is `New` or `Inherit`, which uses the parent scope's value. A scope still on `Legacy`, the earlier per-user Claude in Slack, replies in channels only with a retirement notice. Channels with guests and Slack Connect channels also depend on `How should Claude work in channels with guests`.